**I saved an `apc_` ID when I created a credential last month. How do I look up that one record in Python without looping over the whole Claude Tag Bundle?**

Use `retrieve` from the Claude Tag API, which is in beta and available to Claude Enterprise organizations only. It takes two IDs. The credential's `apc_` ID is the positional argument, and the Bundle's `capp_` ID goes in the `bundle_id` keyword:

```python
import anthropic

client = anthropic.Anthropic()

credential = client.beta.organization.claude_tag.bundles.credentials.retrieve(
    "apc_01SvpyRQK3nN6eH9uhRA7n1q",
    bundle_id="capp_011CZkZjLP1cWxj5EtMmdgbq",
)

print(credential.display_name)
```

Keep the Bundle ID next to the credential ID in your records so that you have both for this call. The result won't include the secret, since no Claude Tag API response holds it.